A contractor paid through both QuickBooks and PayPal should appear once, with a summed total, before any 1099 decision is made. One way to spot such duplicates is to compare a PayPal email address with a QuickBooks vendor name; in Anthropic's sample data, that match gives copywriter Jenna Torres a combined USD 9,600. Recipients found solely in PayPal, with no QuickBooks record, still get their own row. This is Step 2, "Aggregate and deduplicate," of the year-end 1099 example in the Small Business plugin's tax-season-organizer skill.